**Q: Does an MCP spec proposal get thrown out if it isn't about one of the roadmap topics?**

It isn't rejected automatically, but it has a harder path. In the Model Context Protocol (MCP), spec changes are proposed as Specification Enhancement Proposals, or SEPs. A SEP that falls within one of the roadmap's priority areas, such as Agentic Messaging Primitives or HTTP-Native Transport Unification and Hardening, gets expedited review and has the best chance of acceptance. A SEP outside those areas should expect a longer queue and a higher bar for justification. The reason is that maintainer review time is scarce, and the Core Maintainers spend it on the priority areas first.